A 1, 2 or 3 star review on Etsy, or any review that leaves the seller upset, is the situation one skill in the Review Replies for Etsy plugin is built for. When feedback is negative or unfair, this skill responds calmly in two places, with a private message to the buyer and a reply posted publicly. In the Claude marketplace listing, the skill is named handle-bad-review.